A developer evaluating Notion is puzzled: the company already has an AI agent of its own, so why bring in another for certain jobs? Eric Liu, Product Manager at Notion, explained the split in Anthropic's Claude Managed Agents case study. "Our agent is good at using Notion, but it's not the best at coding, and Claude is very good at that," he said. He added that a whole world of files exists beyond Notion pages, and that Claude is really good at generating that "long tail of artifacts." The developer might also ask whether such jobs must run one after another. They do not have to: Liu described kicking off 30 prototype tasks at once, leaving, and coming back to find all of them completed.